**Q: After code is in production, does Anthropic still run the usual programs like bug bounties and red teams?**

Yes. Deputy CISO Jason Clinton lists them as standard practice in his July 21, 2026 article "How Anthropic secures its AI-native software development lifecycle." Anthropic has a public bug bounty program, red team simulated attacks, and regular vulnerability scans across its dependencies, secrets, supply chain, cloud posture and containers. Claude plays a large role in these programs.

Clinton says the larger changes to monitoring, the ones resulting from an AI-native lifecycle, are in two other areas: alert triage and code migrations.